**Q: What argument do I pass to `anthropic.Anthropic()` to hand it my OpenTelemetry tracer?**

None. The Anthropic Python SDK emits its spans into the global tracer provider, the object that creates spans. You make a provider global with `trace.set_tracer_provider()`. Order matters: register it before the first call you want traced.

```python
import anthropic
from opentelemetry import trace
from opentelemetry.sdk.trace import TracerProvider
from opentelemetry.sdk.trace.export import BatchSpanProcessor
from opentelemetry.exporter.otlp.proto.http.trace_exporter import OTLPSpanExporter

provider = TracerProvider()
provider.add_span_processor(BatchSpanProcessor(OTLPSpanExporter()))
trace.set_tracer_provider(provider)

client = anthropic.Anthropic()
```

This code needs `opentelemetry-sdk` and `opentelemetry-exporter-otlp-proto-http` installed. The exporter reads `OTEL_EXPORTER_OTLP_ENDPOINT` and `OTEL_EXPORTER_OTLP_HEADERS` from the environment. SDK tracing was in beta as of October 13, 2026.